**Inclusion proof `404` for a just-served event**

An inclusion proof shows that an event is committed in Anthropic's Access Transparency transparency log (beta). The request can return `404` for an event you were just served, because the event arrived moments before a checkpoint (the log's signed commitment to its entries) covering its position was published. A covering checkpoint follows shortly, so retry after a short delay. Escalate an event whose proof is still unavailable a day later.